Sessions in the beta Bedrock API of the Claude Platform have six basic operations. The collection path takes `POST` to create a session and `GET` to list sessions. The path for one session takes `GET` to fetch it, `POST` to update it and `DELETE` to delete it. Archiving has a path of its own.

```
POST   /anthropic/v1/sessions
GET    /anthropic/v1/sessions
GET    /anthropic/v1/sessions/{session_id}
POST   /anthropic/v1/sessions/{session_id}
DELETE /anthropic/v1/sessions/{session_id}
POST   /anthropic/v1/sessions/{session_id}/archive
```